Rafael injured his wrist cycling and finds long typed prompts painful. For now he has been recording notes on his phone and pasting the text into Claude Code.

Voice dictation in Claude Code removes that detour. When it is enabled, the `Chat` keybinding context, which covers the main chat input area, gains the action `voice:pushToTalk`. Its default key is Space, and it dictates a prompt. Whether Rafael holds the key or taps it depends on the `/voice` mode in use. The action is available only while voice dictation is enabled.

If he wants a different key, he runs `/keybindings` and binds the action in a `Chat` block of `~/.claude/keybindings.json`:

```json
{
  "bindings": [
    {
      "context": "Chat",
      "bindings": { "meta+v": "voice:pushToTalk" }
    }
  ]
}
```

Here `meta` is Option on macOS and Alt on Windows and Linux.